**Questions and answers: finishing a session-report page**

The session-report skill in Anthropic's `claude-plugins-official` repository has Claude produce an HTML report of Claude Code usage by editing a copy of a bundled template. These questions cover the later stages of that job.

*How does usage data get into the page?*
Claude takes the full JSON produced by the skill's analyzer and puts it in place of the contents of this element:

```html
<script id="report-data" type="application/json">
```

*Does Claude write the tables?*
It does not. The page's own JavaScript builds the hero total, all tables, bars and drill-downs from the embedded JSON automatically. The template is also where sorting, expand/collapse and block-character bars come from, which leaves Claude responsible for data and narrative instead of markup.

*Are subagent tokens missing from the prompt figures?*
They are not. The JSON's `top_prompts` section includes subagent tokens already, and task-notification continuations are folded into the originating prompt.

*What goes at the bottom of the page?*
The `<!-- AGENT: optimizations -->` block is there. Claude fills it with 1–4 suggestions, each a `<div class="callout">` tied to specific rows of the data. Existing sections of the page keep their structure.

*What style does the commentary use?*
The skill asks for terse, specific writing that cites real project names, numbers and timestamps from the JSON.

*What happens once the file is saved?*
Claude gives the user the saved file path. The skill tells it not to open the file or render it.